**Shared issuers in a self-hosted Claude Managed Agents upgrade**

A shared issuer is an identity provider that uses one `issuer_url` for all of its customers, as Google and GitHub Actions do. Such a provider issues valid tokens to people outside your organization, which leaves your `roles` entries as the only thing keeping them out. When you upgrade self-hosted Claude Managed Agents from 0.17.0 or earlier, the new release refuses to start with some unsafe entries, but it doesn't detect every one. Change the provider's issuer entry so that it follows the rules for providers that other organizations share.